**Q: My coding agent has edit tools, yet when I asked "Can you suggest some changes to improve this function?" it just listed ideas. Is tool use broken?**

Probably not. Current Claude models, including Claude 4.6 and later models and Claude Haiku 4.5, are trained to follow instructions precisely. Ask for suggestions and you will sometimes get only suggestions, even when you meant for the edits to be made. These models benefit from explicit direction to act, so phrase the request as a command:

```text
Change this function to improve its performance.
```

```text
Make these edits to the authentication flow.
```

Both versions tell Claude to make the changes itself.